**Am I right that I can't talk the supplier-quote-request skill in Claude for Manufacturing past a drawing revision mismatch, even when I'm in a hurry?**

That's right. The skill has two hard stops, a revision mismatch and restricted technical data, and both block the work instead of merely warning. Neither can be overridden in conversation; each needs its owner at the plant. The skill is strict on two related points. When the work is triggered by a supplier-caused flag, it checks that the flag has already been approved and does not assume approval from the flag's existence. It also writes nothing back to the ERP system: no vendor, no purchase order and no award.